**How do I make a Claude Code release gate hook fail closed if the script hangs or won't launch?**

Add `"onFailure": "block"` to the command hook. It requires Claude Code 2.1.295 or later. This `PreToolUse` hook, which runs before Claude calls a tool, matches the `release` tool on every MCP server:

```json
{
  "hooks": {
    "PreToolUse": [
      {
        "matcher": "^mcp__.*__release$",
        "hooks": [
          { "type": "command",
            "command": "/opt/example-corp/claude-hooks/release-gate.sh",
            "args": [],
            "onFailure": "block" }
        ]
      }
    ]
  }
}
```

Claude Code then blocks the tool call in three cases: the script can't start, it times out, or it exits with an unexpected code. The empty `args` list runs the script directly instead of through a shell. On Windows outside WSL, a bash gate script launched this way can't start, so every release is blocked.